A film festival's submission sorter refuses to call a job finished until every planned stage has a tick. One night a stage named "Resolve duplicates" never lit up, and the page stayed on "working" long after the job was over.

In Claude Managed Agents (beta), a dynamic workflow run announces its declared `phases` on `workflow_run.created`, yet clients must accept that a listed phase may never start, even in a run that completes. No event is sent for such a phase, so waiting for one is endless.

Ticks are also weak evidence: `workflow_run.phase_started` and `workflow_run.phase_ended` say which phase is open, not whether its work finished. How the run turned out comes from its end event, `workflow_run.status_ended`, and the `result.type` there. The sorter should close the job on that event and mark any unlit stage as never started.